Running the `/plugins` command is the first step, followed by locating "pr-review-toolkit" in the user's personal marketplace and installing it. If needed, there is a second route, which is adding the plugin manually to settings. Those are the two installation methods given in the README for the PR Review Toolkit, the pull request review plugin kept in Anthropic's `claude-plugins-official` GitHub repository.